The Picking the Right Model workshop demo, part of Anthropic's Code with Claude conference materials, does not run all 50 airline tasks of Sierra's tau2-bench. For the sake of time it uses a subset of 20 tasks stratified by difficulty, with tasks ranked by Haiku's baseline pass rate across 3 trials (the Haiku model in the workshop's sweep is `claude-haiku-4-5`). The task IDs are given to tau2 through `--task-ids`:

```
0 1 2 6 8 9 10 11 14 15 16 17 18 19 20 22 31 33 41 42
```